The Accounts reference of the Zoom plugin for Claude (`references/accounts.md` in the rest-api skill) carries a note about scopes, the named permissions a Zoom app uses. It says that scope names are defined per operation and frequently use granular scope names. Its instruction follows from that: "Check the API Hub operation page for the exact scopes before implementation." The endpoint tables in the file list methods, paths, summaries and operation IDs, without scope names.